Priya builds a floor-plan editor, and she wants it to appear inside her product's panel in a Claude conversation. Production runs at `editor.example.com`, and a second build listens on port 8443.

Her panel is an MCP App view, one rendered instance of the app's UI in Claude. A website loaded in an `<iframe>` there has to be declared in `_meta.ui.csp.frameDomains` on the view's `ui://` resource. Each entry is an `https` origin in one of three forms:

* `https://editor.example.com`, an exact origin, matches that host on the default HTTPS port.
* `https://editor.example.com:8443` matches that host on that port.
* `https://*.example.com`, a subdomain wildcard, matches hosts below `example.com` at any depth. Custom connectors, which users add by URL, must declare sites without wildcards.

Priya writes two entries:

```json
{
  "_meta": {
    "ui": {
      "csp": {
        "frameDomains": ["https://editor.example.com", "https://editor.example.com:8443"]
      }
    }
  }
}
```

Claude must also allow each origin for her connector before it loads.